**`--ssl-policy ELBSecurityPolicy-TLS13-1-2-2021-06` for Claude apps gateway**

`--ssl-policy ELBSecurityPolicy-TLS13-1-2-2021-06` pins a modern TLS floor on the HTTPS listener of the Application Load Balancer (ALB) in front of Claude apps gateway, the private endpoint for Claude Code sessions. If the flag is omitted, the listener falls back to the legacy `ELBSecurityPolicy-2016-08` default, which still accepts TLS 1.0/1.1. The worked AWS example on ECS Fargate listens on port 443 with your ACM certificate. `$ALB_ARN` identifies the load balancer and `$TG_ARN` the target group:

```bash
aws elbv2 create-listener --load-balancer-arn "$ALB_ARN" \
  --protocol HTTPS --port 443 \
  --ssl-policy ELBSecurityPolicy-TLS13-1-2-2021-06 \
  --certificates CertificateArn=<your-acm-certificate-arn> \
  --default-actions Type=forward,TargetGroupArn="$TG_ARN"
```